**Why async work can run on the calling thread in the Anthropic Java SDK**

An async call made with the Anthropic Java SDK can end up doing work in the thread that made the call. This can happen when the SDK's 64 pool threads are all occupied, because the submitting thread then runs the task itself. The behavior dates from version 3.12.0 (2026-11-20), which moved async requests, along with callbacks chained onto their returned futures, away from the common pool and the HTTP client's threads and onto a dedicated pool limited to 64 threads.